**Which plan do I need for Claude Code or Cowork in the Linux app?**

Any paid plan. When Anthropic announced the Claude Desktop beta for Linux on June 30, 2026, it stated that chat, Claude Cowork, and Claude Code are available on all paid plans. The statement covers the three together and does not reserve any of them for a particular paid tier. Besides the plan, check your system: the Linux beta of Claude Desktop runs on Ubuntu and Debian, on x64 and arm64.